The Google Calendar connector lets you put schedule questions and event requests to Claude in plain language once it's turned on in a conversation. Examples include "What meetings do I have tomorrow?", "Do I have any conflicts next week?", "Who's attending the budget review meeting?", and "Add a 30-minute budget review to my calendar on Friday at 2 PM". In the same conversation you can follow up about attendees, event timing and duration, or related meetings and patterns.